**Rewriting a deny rule so that it survives the upgrade**

Picture a service that rejects one agent by comparing the `sub` claim of its token. Once self-hosted Claude Managed Agents moves up from 0.17.0 or earlier, that claim ends with `/issuers/<tenant>/agent/<agent-id>` (with `default` as the normal tenant), so the comparison silently stops matching. One repair, for rules that must keep `sub`, is to accept the current value and the new format together. The preferred repair drops `sub` and matches on `agent_id`, plus `iss` when more than one issuer is trusted.